Turning a dead-end inquiry into a quick, reputation-building answer depends mostly on two lists: the work a business does not take on, and whom it refers that work to. They sit beside two others, "Takes on" (services, customer, geography, deal size floor) and "Hot signals, beyond the defaults." Above all four come a Built date with the number of closed-won deals and customers used and an Updated line saying what changed. A worked example shows a referral list:

```
Refer out to:
  Refrigeration → Basin Cooling, ask for Teri
  Residential new build → Halvorsen Heating
```

This format is the criteria template of the speed-to-lead skill in Anthropic's Small Business plugin.